Seeing a paging value repeated in a 400 `invalid_request_error` from the Claude Platform Compliance API's Activity Feed means the value was not an API-issued cursor and not a well-formed activity ID either:

```text
Invalid activity_id format: 'activity_invalid123'
```

On the chat and chat message endpoints the same status and type come with the parameter's name instead of its value, for example `Invalid pagination cursor for 'after_id'`. In each case the cause is an undecodable `after_id` or `before_id`.